Managing H.323/SIP devices through the Zoom API is matched only to `:admin` scopes in the granular OAuth scopes reference of the partner-built Zoom plugin for Claude. Creating a device maps to `h323_device:write:device:admin`, updating one to `h323_device:update:device:admin`, and deleting one to `h323_device:delete:device:admin`. Listing all such devices has a different resource name and maps to `h323_device:read:list_devices:admin`. The four scopes share the `h323_device` prefix.